Five recruiters at a logistics firm each built their own setup in Claude for writing job postings. They email files back and forth, and the postings read as though five different companies wrote them. Their manager, Colin, wants everyone working from one set of documents and rules.

A shared project solves this, provided the firm is on a Claude for Work plan, meaning Team or Enterprise. A project is a workspace with a knowledge base of uploaded documents and instructions that apply to all its chats, and its collaboration features are available to users on those plans. Colin can build one project containing past postings and the house rules, then share it with the recruiters using the "Share" button to the right of the project name. All five then benefit from the same context, instructions and accumulated knowledge.